**Do I need to upload my repository somewhere so Claude's text editor tool can open it?**

That picture has the direction reversed. The text editor tool is a client-side tool, which means it runs in your environment, and Claude never reaches into the file system on its own. Claude sends a request describing what it wants done, and your code does it where the files already are.

There are four commands your code can receive: `view`, `str_replace`, `create` and `insert`. For example, Claude may ask to `view` the path `src/`. Your program lists that directory and sends the listing back. Edits follow the same pattern, so a file changes only when your own code performs the change that Claude requested.